**Pre-approving an in-process MCP tool (TypeScript Agent SDK)**

To let Claude call a tool on an in-process MCP server without asking for approval, put the tool in `allowedTools`, for example `allowedTools: ["mcp__records__*"]` for all tools on a `records` server. A per-tool policy entry is the wrong place for this. Although `McpServerToolPolicy` (available from Agent SDK v0.3.301 with Claude Code v2.1.301) lists `"always_allow"` as a `permission_policy` value, that value has no effect on in-process servers:

```typescript
// Ignored on an in-process server
tools: [{ name: "delete_record", permission_policy: "always_allow" as const }]
```